Lena, a novelist on Claude Max, is happy to let most of her conversations help improve Claude, but she wants to brainstorm one plot twist without it being used that way. Her workaround has been to switch her sharing setting off before such chats and back on afterward. Incognito chats make the toggling unnecessary. An Incognito chat in Claude is not used to improve Claude, and that holds even when Model Improvement, the option in Privacy Settings that allows Anthropic to use chats and coding sessions to improve Claude, is enabled. Lena can leave Model Improvement on for her regular writing sessions and open an Incognito chat for the brainstorm she wants kept out.